An engineering manager preparing a slide for her board keeps hearing that automated database moves only pay off for huge estates, and she wants a vendor's own words on the question. Caylent's team addressed it in Anthropic's case study of the company. Speaking about a migration of 257 Oracle objects that Caylent Accelerate completed for a software asset management company, the team said: "The economics hold whether the migration is large or small." Accelerate is the agentic delivery system Caylent built on the Claude Agent SDK. That Oracle job took about 268 hours against a scope of roughly 1,486. The comparison point was Arborgold, a larger engagement with 2,500 SQL Server stored procedures, which finished in about 220 hours instead of roughly 2,600. The statement is Caylent's own assessment of its engagements.